If all you want is to get words into Claude's prompt box without using the keyboard, speech-to-text is enough, and the Claude apps call that dictation. If you also want to hear Claude answer aloud and keep a spoken back-and-forth going, you need the other feature. That complete two-way spoken conversation goes by the name voice mode.